**Exercises with solutions: interleaved thinking on Azure-hosted Foundry**

Interleaved thinking lets Claude reason about a tool result before acting again. Each exercise concerns the Messages API.

**Exercise 1.** Name every model listed for interleaved thinking on Microsoft Foundry (hosted on Azure), with its status.

*Solution.* There are eight. Seven are Available: Claude Opus 5.5, Claude Opus 5, Claude Opus 4.8, Claude Sonnet 5.6, Claude Sonnet 5.5, Claude Sonnet 5 and Claude Haiku 5.5. The eighth, Claude Haiku 4.5, is in beta and needs the deprecated extended thinking together with the beta.

**Exercise 2.** Which Claude Opus models are Available on Microsoft Foundry (hosted on Anthropic) but absent on Azure hosting?

*Solution.* Anthropic hosting, like Claude Models on Google Cloud (Google managed), has Claude Opus 5.6, 5.5, 5, 4.8, 4.7 and 4.6. Removing the three that Azure hosting lists leaves Claude Opus 5.6, Claude Opus 4.7 and Claude Opus 4.6.

**Exercise 3.** A developer wants Claude Fable 5.1 to interleave on Microsoft Foundry. Which hosting option fits?

*Solution.* Anthropic hosting fits. It lists Claude Fable 5.2, 5.1 and 5 and Claude Mythos 5.2, 5.1 and 5, the same six as the Google-managed platform. Azure hosting lists no Fable or Mythos model.

**Exercise 4.** Does the Mythos coverage on Anthropic hosting extend to Claude Mythos Preview?

*Solution.* It does not. Claude Mythos Preview has the feature on the Claude API, but it is unlisted on both Foundry options and on the Google-managed platform.